To learn how many people use an AI tool and how often, a company running a pilot can measure daily active users, feature utilization rates and session frequency across departments. To understand the user experience and find what needs improving, it can collect Net Promoter Scores (NPS), ratings of task difficulty and users' willingness to recommend the tool to colleagues. Anthropic's Enterprise AI Transformation Guide labels the first group adoption metrics and the second group satisfaction scores.